**Q: I've always quit and relaunched Claude Code after touching `settings.json`. Do I really need to keep doing that?**

You don't. An edit to `settings.json` takes effect in the running Claude Code session after a brief file-stability delay, with no restart. That holds even when the file didn't exist at session start, and even when you create the project's `.claude/` folder itself partway through the session.

One version caveat applies to that last case. Before v2.1.257, Claude Code didn't detect edits in a `.claude/` folder that was created after the session started. If you're on an earlier release and made the folder mid-session, that limitation explains why your change wasn't picked up.